**I maintain our LLM gateway. Do Manual mode requests from the Claude tab look any lighter than Auto mode ones, or should I expect the same payload?**

Expect the same. Starting with Claude Desktop 19.28495.1, a Claude tab session in **Manual** mode asks the model provider behind your gateway to review shell commands and sub-agents, and each request from such a session includes the parts that an Auto mode request includes. Your gateway therefore receives identical details about the session in both modes. This applies to every request of the session, not only the ones that lead to a shell command. Code sessions in **Manual** mode don't ask for a review of shell commands.